Tokens are the unit in which usage of Claude, Anthropic's AI model, is measured. The same unit applies in two places. A person monitoring a usage bill is looking at usage counted in tokens, and a person wondering when a rate limit will kick in is also dealing with a measurement made in tokens.